On Monday morning, Hana, a support operations lead at an online furniture shop, asks a simple question: how old is the skill that her team relies on, and when did it last change? The engineer beside her manages the shop's Anthropic resources in Terraform.

He answers with the `anthropic_skill` data source from the Anthropic Terraform provider (`anthropics/anthropic`, a public beta), which reads a skill. It has two read-only String attributes for dates. `created_at` is an ISO 8601 timestamp of when the skill was created, and `updated_at` is an ISO 8601 timestamp of when the skill was last updated. ISO 8601 is a standard text format for dates and times. Neither value can be set in the configuration, so he outputs both:

```hcl
output "skill_created" {
  value = data.anthropic_skill.returns.created_at
}

output "skill_updated" {
  value = data.anthropic_skill.returns.updated_at
}
```